**Q: Which effort level should I start with on Claude Fable 5?**

Start at `high`, the recommended default for most tasks. Effort is the primary control Claude Fable 5 gives you for trading intelligence against latency and cost, so it is the first setting to think about when you tune a workload.

From that starting point, move according to the job:

- `xhigh` suits your most capability-sensitive workloads.
- `high` covers most tasks.
- `medium` or `low` suits routine work.

An application that mixes a few very demanding tasks with many routine ones can apply this per workload: reserve `xhigh` for the demanding ones and run the routine ones at `medium` or `low`.